The payroll cross-check in month-end-prep, a skill in Anthropic's Small Business plugin, compares payroll connector totals with the accounting ledger. Net pay plus employer taxes plus contractor wages should appear as the month's payroll expense lines. When the two sides differ by more than 0.50 in the business's currency, the gap becomes a reconciliation item. The skill names two usual causes: a payroll run posted to the wrong month, or a payroll journal that has not been posted yet.